Oleksandr's team does its cloud work in AWS, and he is scripting the setup of a Claude-based assistant for a hotel chain's back office. He has the JSON ready but does not know where to send it or what the request must declare.

The fit is Create Agent in Claude Managed Agents on Amazon Bedrock, a beta API. The example call is a POST to a regional Bedrock address:

```
POST https://bedrock.$AWS_REGION.amazonaws.com/anthropic/v1/agents
Content-Type: application/json
anthropic-version: 2026-10-21
anthropic-beta: managed-agents-2026-04-01
```

`$AWS_REGION` stands for his AWS Region. The three headers give the body's format, the version value `2026-10-21` and the beta name `managed-agents-2026-04-01`. The example request is also signed with AWS SigV4 credentials. Only a caller signed in as an IAM role can create an agent, because only such a caller can send the required `execution_identity` role.